**Q: At what point do I actually assign the work to AI? (Claude Academy, AI Fluency for Creative Work)**

You assign it in the third step, called Task Delegation. The course breaks Delegation into three components, and two of them have to be done before any work is handed out. Problem Awareness asks you to be clear on the problem you are really solving. Platform Awareness asks you to understand the tool, since you cannot choose what to pass to something you do not understand. With both in place, Task Delegation assigns the work. The three Diligence checks, Creation, Transparency and Deployment, help you carry out that delegation responsibly.